**Dialogue: an analyst and a developer discuss a Claude Opus 5 summarization job**

*Analyst:* Your config says `claude-opus-5`. My notes also mention "aliases" and "pinned snapshots". Where do I learn what those terms mean?

*Developer:* Read "Model IDs and versioning" at https://platform.claude.com/docs/en/about-claude/models/model-ids-and-versions. It explains how model IDs, aliases and pinned snapshots work.

*Analyst:* Will it also tell me when Claude Opus 5 goes away?

*Developer:* That question belongs to a different page. The versioning page is about how identifiers work. Lifecycle status and retirement commitments are on "Model deprecations", https://platform.claude.com/docs/en/about-claude/model-deprecations, and it covers every Claude model, so you can check the rest of our fleet there too.

*Analyst:* And for this model?

*Developer:* Claude Opus 5 is Active (legacy), with retirement not sooner than July 24, 2027. Anthropic suggests considering a migration to Claude Opus 5.6.

*Analyst:* Then I should price both. We run the summaries as batches.

*Developer:* Base prices are $5 input and $25 output per million tokens on Claude Opus 5, and $4 and $20 on Claude Opus 5.6. Batch API requests are 50% off, which brings Claude Opus 5 to $2.50 and $12.50.

*Analyst:* Can I use one percentage for cache reads?

*Developer:* No, it depends on the model. Prompt caching reads cost 10% of base input on Claude Opus 5 and 5% on Claude Opus 5.6. Take those rates, and the batch discount, from the full price list on the Pricing page: https://platform.claude.com/docs/en/about-claude/pricing.